Three JSON-related imports in a poetry-workshop app compile cleanly, while a fourth line, meant for showing Claude's feedback as it flows in, stays red. The developer had written all four with the same Java prefix.

Only the depth is wrong. The Claude API Java SDK places `JsonValue`, `JsonField` and `JsonSchemaLocalValidation` directly under `com.anthropic.core`. `StreamResponse` lives one level further down, so its full name includes `http`.

```java
import com.anthropic.core.JsonValue;
import com.anthropic.core.JsonField;
import com.anthropic.core.JsonSchemaLocalValidation;
import com.anthropic.core.http.StreamResponse;
```

Adding the `http` segment clears the error. A wildcard such as `com.anthropic.core.*` would cover the three JSON types and still miss `StreamResponse`, since Java wildcards stop at one package. These four types are separate from the request and response types under `com.anthropic.models`.